**Q: I declared my variable as `*pagination.PageCursor[anthropic.BetaManagedAgentsMemory]` for listing memories in Go, and the types don't line up. What did I get wrong?**

The element type is the problem. In the Anthropic Go SDK, the beta method `client.Beta.MemoryStores.Memories.List` returns a page of a union type, `*pagination.PageCursor[anthropic.BetaManagedAgentsMemoryListItemUnion]`, not a page of plain `BetaManagedAgentsMemory` values.

```go
var params anthropic.BetaMemoryStoreMemoryListParams
var page *pagination.PageCursor[anthropic.BetaManagedAgentsMemoryListItemUnion]
page, err = client.Beta.MemoryStores.Memories.List(ctx, memoryStoreID, params)
```

The mix-up is easy to make, because `New`, `Get` and `Update` on the same sub-service do return `*anthropic.BetaManagedAgentsMemory`. `List` takes the memory store's ID and sends GET /v1/memory_stores/{memory_store_id}/memories.